# Structured output from Claude Code hooks

A hook in Claude Code is a user-defined handler, such as a shell command, that runs automatically at a point in the session lifecycle. A command hook has two ways to tell Claude Code what should happen next.

The simpler way is the exit code, and its vocabulary is small: the hook can block, or it can stay silent. The richer way is JSON output. Here the hook skips exit code 2, exits 0, and prints a JSON object to stdout. Claude Code looks for specific fields in that object, among them the decision control fields that block an action, allow it, or escalate it to the user. A single hook should commit to one of these styles: exit codes alone, or exit 0 together with JSON.

## The three kinds of fields

1. **Universal fields.** There are five: `continue`, `stopReason`, `suppressOutput`, `systemMessage`, and `terminalSequence`. All events accept them, although some events discard them or send `systemMessage` to a place other than the transcript.
2. **Top-level `decision` and `reason`.** Some events read this pair to block or to give feedback.
3. **`hookSpecificOutput`.** This nested object serves events that need richer control. It must contain `hookEventName`, set to the name of the event.

The following object uses the third kind to pass a note into Claude's context window after a tool runs:

```json
{
  "hookSpecificOutput": {
    "hookEventName": "PostToolUse",
    "additionalContext": "This file is generated. Edit src/schema.ts and run `bun generate` instead."
  }
}
```

One universal field is inert. `suppressOutput` has a default of `false`, and setting it changes nothing.